Someone responsible for an engineering budget who wants to oversee spending on Claude models called through Microsoft Foundry should look to the organization's Azure subscription, since costs are managed there. Payment goes through the Azure Marketplace. On that bill, Claude usage is counted in a unit named the Claude Consumption Unit, which is how Claude in Microsoft Foundry is charged.